Two developers at a brewery-software company test the same inventory-forecasting request. It fails on the Claude API as soon as the model is `claude-fable-5-2`. One of them remembers that the company has an older agreement with Anthropic under which no data is retained.

That agreement is the likely cause. Claude Fable 5.2 and Claude Mythos 5.2 are designated Covered Models and require 30-day data retention, as Claude Fable 5.1 and Claude Mythos 5.1 do. On the Claude API, a request from an organization or workspace without 30-day retention fails. Neither 5.2 model is available under legacy zero data retention (Legacy ZDR) arrangements unless Anthropic expressly authorizes it.

An organization with a Legacy ZDR arrangement has two routes: contact its Anthropic account team, or configure retention for individual workspaces. The brewery team could take the second route for the workspace that runs the forecasts.